**Two ways to stream Claude tool use in Java, compared**

The Anthropic Java SDK lets an application stream a conversation that involves tools either by driving each request itself or by delegating to the tool runner, the SDK helper that executes tool calls. The two routes differ in who runs the tools and in how damaged tool input shows up.

| | Your own loop | Tool runner |
|---|---|---|
| Entry point | `client.messages().createStreaming(params)` | `toolRunner.streaming()` |
| What you get | A `StreamResponse<RawMessageStreamEvent>` | One `StreamResponse` per turn |
| Who runs the tools | Your code | The runner |
| Cut-off tool input | `MessageAccumulator` returns it as `{}` | A call cut off by `max_tokens` is skipped |
| Invalid JSON in tool input | `MessageAccumulator` returns it as `{}` | The call is run |
| Where to check | `stopReason()` and the input, before running the tool | The input, inside the tool |

On the first route, `params` is a `MessageCreateParams` object. The returned `StreamResponse` is opened in a try-with-resources block, its events are read through `streamResponse.stream()`, and `MessageAccumulator` turns them into the final message. Because truncated input and malformed input both become `{}`, the application looks at `stopReason()` as well as the input before it executes anything.

On the second route, streaming does not switch off tool execution. The runner filters out calls that `max_tokens` cut off, yet a call with invalid JSON still reaches the tool, which makes the tool body the place for validation.

The accumulator has one further use when the request asks for structured output. Given a class, it returns the typed message:

```java
accumulator.message(BookList.class)
```

Here `BookList` is the application's own output class.